For a unit of work in your Python service to enclose everything that the Anthropic SDK and the Claude API trace on its behalf, the SDK call has to happen while your OpenTelemetry span is open. The API span then sits within the SDK span, which sits within yours. Get a tracer with `trace.get_tracer(...)` and indent the call under `start_as_current_span(...)`. The example uses the beta sessions API, with `session` as an existing session.

```python
from opentelemetry import trace

tracer = trace.get_tracer("my-service")

with tracer.start_as_current_span("summarize_issues"):
    client.beta.sessions.events.send(
        session.id,
        events=[{"type": "user.message", "content": [{"type": "text", "text": "Summarize the open issues"}]}],
    )
```